Requests that need different inference locations don't have to be split into separate batches on Claude Platform. A single batch can hold some requests restricted to US-based infrastructure (`"us"`) and others routed to any available geography (`"global"`), on Claude 4.6 and later models. This works because every request submitted through the Batch API can carry its own `inference_geo` value.